`MessageNewParams.Thinking` in the Anthropic Go SDK configures thinking, the internal reasoning Claude does before it answers a Claude API request. Its behavior when unset follows the model. On Opus 4.7 and Opus 4.8, leaving it unset meant no thinking. On Claude Opus 5, thinking is on by default, and an unset field runs adaptive thinking, where Claude decides when and how much to reason. On Claude Opus 5.5, Claude Opus 5.6 and Claude Sonnet 5.6, thinking is always on, so an unset field leaves it running.